**Onboarding sequence for the Google managed offering on Google Cloud**

In Claude Models on Google Cloud (Google managed), Google operates Claude models as part of Google Cloud's Agent Platform. Getting started takes two moves: install an SDK, then make your first request. The SDK is the Anthropic SDK for your language, and the client name for this offering always contains `Vertex` (all lowercase in Go). Examples are `AnthropicVertexClient` in C#, `VertexBackend` in Java, and `Anthropic::VertexClient` in Ruby. Your project needs the Agent Platform API, `aiplatform.googleapis.com`, enabled. The first request names the model in the URL and carries `anthropic_version` in the request body.